`formatting-standards.md` is a reference file in the pitch-deck skill of the Pitch Agent plugin, part of Anthropic's GitHub repository anthropics/financial-services. It sits at `plugins/agent-plugins/pitch-agent/skills/pitch-deck/reference/formatting-standards.md` and holds general PowerPoint formatting guidance for creating pitch decks. The file presents its contents as best practices and says that they should be adapted to the specific template being used.